# Worked Example: A Quarterly Report for One Household

Suppose an advisor uses the meeting-prep-agent plugin from Anthropic's anthropics/financial-services repository and asks for a "quarterly report for [client]", with the client's name filled in. That phrase is a trigger for the plugin's `client-report` skill, along with "client report", "performance report", "generate reports" and "client statement".

Step 1 settles the parameters. The advisor names the client and household and picks a quarter as the period, where year to date (YTD), annual or a custom range were the alternatives. All accounts are included, though a specific account could have been chosen. The benchmark is the S&P 500, a 60/40 blend, or a custom one matching the investment policy statement (IPS). The firm's logo, colors and disclaimers complete the list.

Step 2 begins with a household table that sets portfolio against benchmark, plus the +/- gap, for quarter to date (QTD), YTD, 1-year, 3-year annualized, 5-year annualized and inception-to-date (ITD) annualized periods. The by-account template then follows, with the skill's own sample accounts:

| Account | Type | Value | QTD | YTD | Benchmark |
|---|---|---|---|---|---|
| Joint Taxable | Brokerage | | | | |
| John IRA | Traditional | | | | |
| Jane Roth | Roth IRA | | | | |
| 529 Plan | Education | | | | |
| **Total** | | | | | |

Step 3 shows the household's current allocation as a pie or bar chart, beside a table giving % of portfolio, $ value and benchmark % for each asset class. Step 4 lists each security with its asset class, shares, price, value, % of portfolio and QTD return.